**Busy lunch hours and quiet afternoons**

A restaurant chain's ordering bot sends the same long menu and policy text at the start of every Claude request. At lunch, requests arrive seconds apart. In the afternoon, twenty minutes can pass between them. The developer wants to reduce the time and money spent on that repeated opening.

Prompt caching on Claude Platform reuses a cached prompt prefix from a recent request, which lowers processing time and cost. The default lifetime is 5 minutes, and each use of the cached content refreshes it at no extra cost, so steady lunch traffic keeps the menu cached. A twenty-minute gap outlasts that default. For such traffic a 1-hour lifetime is available, at a higher cache write price than the 5-minute default. The choice depends on how far apart requests usually fall.